**Quick sanity check from someone writing a state machine: `workflow_run.status_running` fires once per run, right after creation?**

Both parts of that need adjusting. For a dynamic workflow run in Claude Managed Agents (beta), `workflow_run.status_running` is sent when the run starts to execute, and that moment can come a while after `workflow_run.created`. The event can also repeat: each time the run resumes after a pause at the session budget, the server sends it again. Runs that the budget paused resume when you raise or remove the budget.

Interrupts are the exception. A resume that follows an interrupt might not send `workflow_run.status_running`. Let your state machine accept the event several times for one `workflow_run_id`, and don't require it as proof of a resume after an interrupt.